The attribution scale in Anthropic's clinical-trial-protocol skill rates how an adverse event relates to the study intervention on five points: Not Related, Unlikely, Possible, Probable and Definite. The investigator assesses each event and documents the rationale, choosing "Possible" or "Probable" when uncertain. For reporting, the five ratings fall into two groups. Possible, Probable and Definite count as related, and Not Related and Unlikely count as unrelated.